How a caller authenticates to the Compliance API depends first on the platform. With Claude Models on Google Cloud (Anthropic managed) or Claude Platform on AWS, the caller presents that platform's credentials, and no key is involved. Where a key is used, there are two choices for requests to `/v1/compliance/*`. One is the Admin API key, which starts with `sk-ant-admin01-...`. The other is the Compliance Access Key, which starts with `sk-ant-api01-...`.